Twenty minutes before a lunch-and-learn, a junior developer has cloned Anthropic's agent-sdk-workshop repository and is opening file after file, unsure which ones he must change to get something running. The guided demo for the Python Claude Agent SDK needs only one edited file, `config.py`. It holds three boolean switches, among them `ENABLE_TOOLS` and `ENABLE_SUBAGENTS`, and all three are `False` by default, so the first run needs no edits. He starts the demo from the repo root every time:

```bash
./workshop demo
```

Running `python 01-guided-demo/agent.py` starts it too. At the prompt he presses Enter to accept the default request, a briefing on the fictional company Tinplate Merchant Systems. To move to the next stage he sets `ENABLE_TOOLS = True` in `config.py` and re-runs the same command.